**The Skills cookbook in anthropics/claude-cookbooks**

The Skills cookbook lives in the `skills/` directory of the GitHub repository anthropics/claude-cookbooks. It is a Jupyter notebook cookbook that demonstrates Claude's Skills feature for document generation, covering Excel, PowerPoint and PDF files. Skills are organized packages of instructions, executable code and resources that give Claude specialized capabilities for specific tasks. The cookbook's CLAUDE.md describes its intended readers as developers who are learning to integrate Skills into their own applications.